**Runbook: narrowing down an unexpected jump in Claude API token usage**

Use this procedure when a Claude Console organization that reports through the legacy Usage and Cost API sees more tokens than expected on a given day. Every call goes to `/v1/organizations/usage_report/messages` with Admin API credentials; keys scoped to a single workspace don't work. New tooling belongs on the Usage and Cost Analytics API (beta).

1. **Find the hour.** Query the day with `bucket_width=1h`, the width meant for daily patterns. The default limit of 24 buckets covers the day, and the maximum of 168 allows a comparison with the surrounding week.

2. **Test a suspected workload.** The filters `models[]`, `service_tiers[]`, and `context_window[]` can be combined. This request returns hourly usage that matches all three:

```bash
curl "https://api.anthropic.com/v1/organizations/usage_report/messages?\
starting_at=2025-01-15T00:00:00Z&\
ending_at=2025-01-15T23:59:59Z&\
models[]=claude-opus-5-6&\
service_tiers[]=batch&\
context_window[]=0-200k&\
bucket_width=1h" \
  -H "anthropic-version: 2026-10-21" \
  -H "x-api-key: $ANTHROPIC_ADMIN_KEY"
```

3. **Collect IDs for the likely owners.** The List API Keys endpoint returns API key IDs. Workspace IDs come from the List Workspaces endpoint or from the Claude Console.

4. **Filter by owner.** Add `api_key_ids[]=apikey_01Rj2N8SVvo6BePZj99NhmiT` for a key or `workspace_ids[]=wrkspc_01JwQvzr7rXLA5AGx3HKfFUJ` for a workspace, substituting your own IDs. To check several keys or workspaces in one call, write the parameter once per ID.

5. **Zoom in.** Once the hour is known, set `starting_at` and `ending_at` around it and switch to `bucket_width=1m` for minute-level analysis. Sixty buckets is the default limit at this width, and 1,440 is the ceiling.